The Claude SDKs have built-in message accumulation and error handling capabilities, and relying on them is a best practice for recovering from streaming errors on the Messages API. The Python SDK, for example, can stream internally and return the complete `Message` object through `get_final_message()`:

```python
client = anthropic.Anthropic()

with client.messages.stream(
    max_tokens=1024,
    messages=[{"role": "user", "content": "Hello"}],
    model="claude-opus-5-6",
) as stream:
    message = stream.get_final_message()
```

The result is identical to what `client.messages.create()` returns.